The technical lead of a small games studio is asked by his producer which model does which kind of work when a task is split up, and how anyone would know afterwards what the task cost.

If the team uses Abo Fles, a plugin in the Claude marketplace that chooses a model and effort for each subagent, its listing answers both questions. It describes the division of work as "Haiku reads, Sonnet checks, Opus builds". In the plugin's scheme, reading goes to Haiku, checking goes to Sonnet and building goes to Opus. For the cost question, the listing says that each task ends with a receipt in real tokens and dollars. The lead can give the producer that three-part split and point to the receipt that closes each task.